A wedding florist was pointed toward a venue coordinator by a caterer she works with. Her draft opens with a paragraph about her studio and mentions the caterer further down, and she hasn't told the caterer she is using his name.

Two things need fixing, going by the outreach-composer skill in Anthropic's Small Business plugin. The first is placement. Its rule for referral outreach is "Name the referrer in the first line," because burying the name in paragraph two wastes the only real advantage a referral sequence has.

The second is permission, which must come before sending. The skill says to confirm that the referrer is happy to be named, since using someone's name without asking can cost the owner a relationship worth more than the deal. The florist should ask the caterer first and, once he agrees, move his name to the opening line.